`review-summaries/` falls under two lifecycle rules in a customer-held Enterprise Frontier Safeguards (EFS) S3 bucket, and a summary expires at the shorter limit.

| Rule | Prefix | Current | Noncurrent |
|---|---|---|---|
| `anthropic-efs-review-expiry` | `review-` | `review_expiry_days` | `review_expiry_days` |
| `anthropic-efs-review-summaries-expiry` | `review-summaries/` | `transcripts_expiry_days` | 3 days |

The `transcripts/` folder has a rule of its own, `anthropic-efs-transcripts-expiry`: a file there expires after `transcripts_expiry_days`, and its noncurrent version goes 3 days later. The variables default to 28 for transcripts and 2555 for review files.